To keep routes under a daily distance limit, a cycling-tour planner on Claude Sonnet 5.5 restates the limit after each elevation lookup. The developer has two worries: that these inserts invalidate Claude's earlier reasoning, and that the limit is sometimes disregarded.

The first worry is unfounded. The preserved-thinking check asks whether the conversation before a replayed `thinking` block is unchanged. A reminder sent as a mid-conversation system message only appends, and so does a `text` block added after the last `tool_result`. Neither form affects the check.

The second worry matches known behavior. Claude Sonnet 5.5 can ignore the developer's own instructions and reminders when one comes after every tool result, so on that model the planner should stop sending a reminder after each lookup. The reminders it does send go in their own system message after the `user` message holding the results, never in a block with the cyclist's words.